API key users stopped seeing the sign-in screen ahead of anything else when opening Claude Code in VS Code, and signed-out users now see the chat view for as long as their status is unanswered. Both behaviors come from one change in Claude Code 2.1.336, which made the extension's panel wait on Claude Code's sign-in check.